A recipe app lets users photograph handwritten cards, and the developer wants to tell in advance how much of Claude's image allowance each photo takes up. She has been guessing from file size in kilobytes.

On the Claude API the count comes from pixel dimensions. An image costs a number of visual tokens found by dividing width and height by 28, rounding each result up, and multiplying them:

```python
import math

def visual_tokens(width, height):
    return math.ceil(width / 28) * math.ceil(height / 28)

visual_tokens(1000, 700)  # 36 * 25 = 900
```

This Python helper shows that a 1000x700 card costs 900 visual tokens. She compares the result with the model's maximum, which is 4784 for Claude 4.7 and later models and 1568 for all other models. A photo over that maximum, or over the long-edge limit, is downscaled.